`inputSchema` and `handler` are the third and fourth arguments of `tool()`, the TypeScript Agent SDK function that defines MCP tools. `inputSchema` is a Zod schema shape (`AnyZodRawShape`) that defines the tool's input parameters, and both Zod 3 and Zod 4 are supported. `handler` is the async function that executes the tool logic. Its `args` parameter is typed as `InferShape<Schema>`, and it resolves to a `CallToolResult`.

```typescript
inputSchema: Schema, // Schema extends AnyZodRawShape
handler: (args: InferShape<Schema>, extra: unknown) => Promise<CallToolResult>,
```